**Does the coding tool itself need the new snippets?**

A developer of a beekeeping logbook app writes code with Claude Code, and the app calls the Claude API to interpret hive notes. Preparing for Claude Opus 5.6, he considers copying the recommended prompt snippets into both places.

Only the app is a candidate. The Claude Opus 5.6 prompt patterns are for applications that call the API directly. Claude Code builds its own requests and prompts, so the snippets don't need to be added to it.

Claude Code is still useful here, because it can update the app's prompts for him. He enters this in Claude Code:

```text
/claude-api update my prompts for claude-opus-5-6 using https://platform.claude.com/docs/en/build-with-claude/prompt-engineering/prompting-claude-opus-5-6. Only fix behavior that I confirm.
```

The closing sentence of the command limits the fixes to behavior that he confirms.